Instrumentation, in Anthropic's October 2025 article "Fix software bugs faster with Claude," means adding logging statements around suspected problem areas and deploying observability improvements when existing logs aren't enough. The article says this yields valuable insights but has costs. It requires production deployments that introduce risk, and debug logging impacts performance in high-traffic environments. The cycle of instrumenting, deploying and waiting for reproduction often stretches debugging from hours to days.